A configuration file that lists each model's ID for both the Claude API and Amazon Bedrock follows a simple pattern for the Claude 4.6 generation and later. The Bedrock entry repeats the Claude API entry with `anthropic.` placed in front, so Claude Opus 4.8 is `anthropic.claude-opus-4-8` and Claude Sonnet 5 is `anthropic.claude-sonnet-5`. One row breaks the pattern. The `-v1` suffix, gone from Claude Sonnet 4.6 (`anthropic.claude-sonnet-4-6`) onward, last appears on Claude Opus 4.6: `anthropic.claude-opus-4-6-v1`.